**From intake questions to written risks in the pia-generation skill**

The pia-generation skill belongs to the privacy-legal plugin in Anthropic's claude-for-legal GitHub repository. It drafts a Privacy Impact Assessment (PIA), an internal review of a new feature, product or processing activity. Before any drafting, the skill has Claude interview the product team, and the last part of that intake is headed "What could go wrong." It contains four questions. If the data leaked, what is the harm to the person? Could the data be used to discriminate, even accidentally? Would users be surprised this is happening? Is there an opt-out, and should there be one?

The third question has a nickname, the "creepy test." The skill describes it as "not a legal standard but a useful one."

When the PIA is written, the skill sets a quality bar for the risks it lists. Each one should be specific and tied to the design of the feature. Generic risks are discouraged because they pad the document and train readers to skim, so the target is 2-5 real risks, not 15 padded ones.

Three bad risks illustrate the standard. "Data breach" applies to everything and says nothing; a better entry describes location history that support staff can reach through the admin panel without audit logging, so that a malicious insider could track a user undetected. "Non-compliance with GDPR" is circular, because assessing compliance is the job of the PIA, and the fix is to name the specific article and the gap. "Users might not like it" is vague; the improved version says that users who opted out of marketing may still receive it because the opt-out flag isn't checked in this flow.